**Writing a runbook. What are the fail conditions for the tool-call test on a Claude Enterprise MCP tunnel with Docker Compose?**

There are two, and both show up in the log of `mcp-proxy`, the tunnel stack's proxy. Read it within 2 minutes of the member's tool call through the connector:

```bash
docker compose logs --since 2m mcp-proxy | grep "request completed"
```

1. **No line:** nothing for the call appears with the connector's hostname in `request_host`.
2. **Another status:** the call's line has a `status` other than `200` or `202`.

In both cases the next step is to find where the request failed. Add one exception to the runbook: a `401` logged before the member signs in to the connector is normal and isn't a failure.